Aisha, new to Claude Code, keeps doing the same manual follow-ups after Claude finishes a task and doesn't know where to begin automating them.

Delba de Oliveira's article lays out six steps for creating a verification loop, a cycle in which Claude checks its own work and fixes what fails. She says the process is consistent regardless of what is being automated or in what environment:

1. Pick the manual follow-up you did most often this week.
2. Try the built-in `/verify` skill first and see if it helps.
3. Write the procedure in plain English, as you would for a new teammate on day one.
4. Hand it to skill-creator, or drop the markdown file in `.claude/skills/` yourself.
5. Invoke it on a new task, confirm the check runs as part of the output, and iterate if needed.
6. Experiment with skill chaining for an end-to-end verification flow.